Not every Claude model can curate agent memory from past sessions. The supported set is `claude-haiku-5-5`; the Sonnet models `claude-sonnet-4-6`, `claude-sonnet-5`, `claude-sonnet-5-5` and `claude-sonnet-5-6`; the Opus models `claude-opus-4-7`, `claude-opus-4-8`, `claude-opus-5`, `claude-opus-5-5` and `claude-opus-5-6`; and the Fable models `claude-fable-5`, `claude-fable-5-1` and `claude-fable-5-2`. Whichever one the developer selects does the work of the pipeline. That selection is the `model` of a dream in Claude Managed Agents, a research preview feature on the Claude API.